A per-case read treats the pass or fail of one particular eval case as evidence about a configuration. In an eval-driven search to reduce a Claude app's cost, it is not a valid reason to accept a lower effort setting, and it is not a valid reason to reject one either. At reduced effort the set of failing cases changes between runs, so a given case's outcome may differ next time. The decision rests on aggregate non-inferiority, meaning overall quality no worse across multiple runs.